**`$.state` in a Claude Code mod**

`$.state` holds a mod's values for the length of a session, ending when the session ends or the user runs `/clear`, `/resume`, or `/branch`. It is reactive. When a `ui.render` hook (the hook that returns what to draw at a render site, such as a pane) reads a value, it subscribes to that value, and Claude Code redraws the site on every write. The mod makes no `$.ui.invalidate` call for it. A `$.state` value also stays in place when the module reloads, whereas a module-level variable is lost.